Suppose a Go service loses its connection while a Claude Managed Agents session is halfway through a task. On return it has two places to read events from: the session's history and the live stream. Deduplication by event ID keeps them from overlapping. The history comes first, read through `client.Beta.Sessions.Events.ListAutoPaging`, and each ID goes into a set. Live events come second, read from the already open `client.Beta.Sessions.Events.StreamEvents` stream, and any event found in the set is skipped. Paused tool calls, including unanswered ones in the history, still have to be confirmed or denied.